# How to create an OAuth app for Linked billing in the Claude Console

An OAuth app is your product's registration with Anthropic. Linked billing, a beta feature of the Claude API that lets customers pay for their Claude usage in your product, requires one. The registration pairs a client ID with your redirect URI, which is the address in your product where the browser arrives once a customer has approved.

1. Open the OAuth apps page in the Claude Console and click **Create**.
2. Type the app's name. Customers read it at approval time, so lead with your product's name, as in "Example Analytics for Claude". A name can't begin with "Claude", "Anthropic", or a look-alike, and "official" can't sit beside either word.
3. Enter a redirect URI that follows the redirect URI rules.
4. Under **What the app can do**, check that **Bill and link to organizations** is selected. That option grants the `billing:attribution` scope, the permission to bill your customers.
5. Tick **I accept Linked Billing Terms on behalf of** your organization, which accepts the Linked Billing Beta Terms, and click **Continue**.
6. Click **Skip for now** on the client authentication prompt, then again on the **API authentication** screen. The Console creates the app, and you complete both screens later. In the meantime, the app's page shows a warning about what to configure next.
7. Copy the **Client ID** from the top of the app's page.

The client ID begins with `clid_` and isn't a secret. It travels on every request to `auth.claude.com`, which is Anthropic's authorization server, and that includes the redirect that takes a customer to the approval page.